Project instructions shape how Claude engages with questions inside a Claude Project. Because they apply to every chat in that Project, they are written just once. For career decisions, the instructions might ask Claude to respond like a career counselor, asking clarifying questions when the user expresses doubts and helping think through trade-offs when the user proposes ideas. That exchange refines both the career plan and the user's own thinking.